**Administrator's handbook entry: looking after workspaces**

This entry is for people who can open the Claude Console for Claude Models on Google Cloud (Anthropic managed). Of the three predefined IAM roles, that means holders of `roles/claude.admin` on the Google Cloud project. You get in by clicking **Open Claude Console** on the Claude page in the Google Cloud console.

**What you inherit.** When setup finishes, your Anthropic organization contains a single workspace, the Default Workspace. Its name stays as it is, and you can't archive it.

**Where the work happens.** All routine workspace tasks are on one Claude Console page, **Settings > Workspaces**:

- Create another workspace.
- Rename a workspace, other than the Default Workspace.
- Archive a workspace, with the same exception.
- Look up the ID of a workspace.

**Why the ID matters.** Every workspace has its own identifier, which starts with `wrkspc_`; `wrkspc_01AbCdEf23GhIj` shows the shape. Files, skills, batches, Claude Managed Agents sessions, and other workspace resources belong to whichever workspace's ID was set for the request. If you keep a "staging" workspace and a "production" workspace, a batch submitted with the staging ID is a staging resource.

**A request you'll receive.** Developers who hold only `roles/claude.user` can call the API but can't open the Claude Console, so they can't read the ID there. The route for them is to ask someone with Claude Console access. Copy the ID from **Settings > Workspaces**, send it to them, and say which workspace it refers to.